**Unchanged requests that think differently after a Sonnet upgrade**

Suppose a team swaps Claude Sonnet 5.5 for Claude Sonnet 5.6 on the Claude API and edits nothing else. No error appears, yet the requests now run under a different setting. The cause is the default effort level: Claude Sonnet 5.6 uses `medium` when none is given, where Claude Sonnet 5.5 used `high`. The team can set effort to `high` explicitly to keep that level. Because one level produces different amounts of thinking on different models, the team should also try multiple effort levels against its real workload before choosing one.